A large enterprise planning an agentic AI rollout can draw on four recommendations from a company that piloted one. Capable early adopters, in a focused group, should pressure-test real workflows; use cases should be meaningful, since consequential tasks are where trust is built; governance should be seen as an enabler; and value should be counted in more than time saved. The advice comes from Thomson Reuters CTO Joel Hron and concerns Anthropic's Cowork.